**Repeated `error_max_budget_usd` results in one conversation**

When message after message in a streaming-input conversation finishes with `error_max_budget_usd`, the Claude Agent SDK's running spend total has reached its cap. A new message doesn't reset that total, because spend adds up from one message to the next. What does restart the budget is a `/clear`. The cap itself is set by `maxBudgetUsd` in TypeScript, or `max_budget_usd` in Python.